**Signing in to another account ends remote access to a session**

Signing a computer in to a different account halts one Claude Code feature as of version 2.1.340 (December 8, 2026). That release also made the same feature, when started in the desktop app, leave out any earlier messages owned by another account. The feature affected by both of these account rules is Remote Control.